**Isn't `api_key:` mandatory on `Anthropic::Client.new`? I've always pasted my key into the Ruby file while trying out Claude Managed Agents locally.**

It's optional, and a pasted key is the habit to drop: don't hardcode one. When the constructor in Anthropic's Ruby SDK gets no arguments, it resolves credentials from the environment. Any of three things will do: the `ANTHROPIC_API_KEY` variable, the `ANTHROPIC_AUTH_TOKEN` variable, or a profile created by signing in with the `ant` CLI's `ant auth login` command.

```ruby
require "anthropic"

client = Anthropic::Client.new
```

That bare form is the preferred one for local development. If you rely on the profile, note that through at least version 2.22.0 of the `anthropic` gem, the client never renews an `ant auth login` sign-in.